**`MEMORY.md` truncation before Claude Code v2.1.210**

`MEMORY.md`, the auto memory index in Claude Code, loads only up to 200 lines or 25KB, whichever comes first. In versions earlier than v2.1.210, an index that exceeded either limit was cut off silently the next time it loaded. Nothing flagged the problem at the moment Claude wrote to the file, so the write that pushed the index over the limit produced no error.